# Decision guide: which training questions can Claude Academy enrollments answer?

Claude Enterprise organizations can list course enrollments through the Admin API at `GET /v1/organizations/academy/enrollments`. Before building a dashboard on it, compare your questions with the data. Each `academy_enrollment` object holds `type`, `id`, `actor`, `course_id`, `course_title`, `status`, `created_at`, `updated_at` and `badge_issued_at`, with UTC timestamps.

| Question | Answerable? | How |
| --- | --- | --- |
| Who finished a course? | Yes | `status.type` is `completed`, which is final. |
| Who signed up but never began? | Yes | `enrolled` means no lesson started and no quiz taken on Claude Academy. |
| Who has begun? | Yes | `in_progress` follows starting a lesson or taking a quiz. |
| Who left the course? | Yes | The status is `withdrawn`. |
| When did someone first enroll? | Yes | Read `created_at`. |
| What did they score? | No | Scores and quiz attempts aren't included. |
| How long did they study, and how many lessons remain? | No | Time spent and lesson progress aren't included. |
| Who was active this week? | No | `updated_at` doesn't track lesson activity. |

The last row catches many designs. The `updated_at` value reflects whichever is latest: Claude Academy recording the enrollment, a change of status or badge, or the member moving the enrollment to your organization. Someone who stays `in_progress` through several lessons leaves it unchanged.

Counting people per course is simple, since each member has at most one enrollment in a course. For enrollment trends, remember that records brought from Skilljar, the former course site, keep Skilljar's date in `created_at`. Finally, give your status chart a fallback category. Anthropic can introduce new statuses, and any value your code doesn't know should count as not completed.